# Worked example: one click on an Approve button in a Zoom chatbot

Suppose a Zoom Team Chat chatbot has posted a message card with a button whose value is `approve`. This example follows a click using patterns from `build-zoom-team-chat-app`, a skill in the partner-built Zoom plugin of Anthropic's knowledge-work-plugins repository.

**The request arrives.** A button click triggers the `interactive_message_actions` webhook event. In production the endpoint must use HTTPS, which the skill states is required for production webhooks.

**The signature is checked.** The skill's rule is to validate signatures always, using the `x-zm-signature` header. Its verification code first rebuilds the signed string and hashes it:

```javascript
const message = `v0:${req.headers['x-zm-request-timestamp']}:${JSON.stringify(req.body)}`;
const hash = crypto.createHmac('sha256', process.env.ZOOM_VERIFICATION_TOKEN)
  .update(message)
  .digest('hex');
return req.headers['x-zm-signature'] === `v0=${hash}`;
```

The key for this HMAC-SHA256 is the value of `ZOOM_VERIFICATION_TOKEN`, and the output is a hex digest. The request is accepted only if the header matches `v0=${hash}`.

**The handler reads the payload and replies.**

```javascript
case 'interactive_message_actions': {
  const { actionItem, toJid, accountId } = payload;
  
  if (actionItem.value === 'approve') {
    await sendChatbotMessage(toJid, accountId, {
      body: [{ type: 'message', text: '✅ Approved!' }]
    });
  }
}
```

Three values come out of the payload: `actionItem`, `toJid` and `accountId`. Because `actionItem.value` is `'approve'` here, the condition holds. The bot passes `toJid` and `accountId` to `sendChatbotMessage` along with a `body` array that holds one plain-text item of type `message`, and the reply reads "✅ Approved!". A click carrying any other value gets no reply from this code.